Embedding a Zoom meeting in an Unreal Engine project can involve C++ and Blueprint wrappers around the Zoom Meeting SDK, and it raises questions about how a wrapper maps to the SDK beneath it. One skill in the partner-built Zoom plugin for Claude is meant for such projects and includes those mapping questions in its scope. The plugin is published in the GitHub repository `anthropics/knowledge-work-plugins`, and the skill is named `zoom-meeting-sdk-unreal`.